**Reading machine status without relying on colour**

Colour alone must never carry a machine's condition on a Claude for Manufacturing floor drawing. Each box therefore spells out its state next to the machine's name and figures, choosing from `OK`, `WATCH`, `POOR`, `DOWN`, `NO DATA`, `OEE N/A` or `UNCONFIRMED`. The text uses the monospace token `--font-mono`, and `--text-xs` is the smallest size permitted. In the plugin's artifact style guide this label is the state word of the floor schematic.